**iTerm2 stays quiet until forwarding is on**

Aisha, an iOS developer, just switched to iTerm2 after hearing that it would tell her when Claude Code finishes. She starts a long test-fixing job, moves to her design tool, and returns to find Claude has been waiting on a permission prompt. No pop-up ever appeared.

Claude Code sends a desktop notification by default when it detects iTerm2, but iTerm2 shows that notification only after forwarding is enabled in its own settings. The change is made in iTerm2, in three steps:

1. Go to **Settings > Profiles > Terminal**.
2. Check the **Notification Center Alerts** box.
3. Click the **Filter Alerts** button and enable the **Send escape sequence-generated alerts** option.

Should the alerts still be missing afterward, Aisha confirms that iTerm2 has notification permission in her OS settings. If she runs Claude Code inside tmux, she also enables passthrough there.